Keeping one client's files out of work on another client's matter is the default behavior specified for Anthropic's litigation-legal plugin (claude-for-legal repository). The `matter-workspace` skill states the rule without exception: a skill operating in one matter never reads any other matter's folder while the setting is off, and the skill describes this as the confidentiality guarantee that the setting is there to give. That setting is the `Cross-matter context:` flag, which lives in the practice-level CLAUDE.md and is `off` by default.